**Smallest valid `auth` object for JWT bearer auth in Claude Tag?**

It holds `type` plus four required fields. In the Claude Tag API (beta, Claude Enterprise organizations only), an `oauth2_jwt_bearer` credential trades a signed JSON Web Token (JWT) for an access token. The `private_key` field is secret and takes an unencrypted RSA private key in PEM format. The `token_endpoint` is an HTTPS URL with no IP address, username, query, or fragment. The `issuer` becomes the JWT's `iss` claim, and `audience` becomes its `aud` claim.

```json
{
  "type": "oauth2_jwt_bearer",
  "private_key": "YOUR_PEM_TEXT",
  "token_endpoint": "https://login.example.com/oauth2/token",
  "issuer": "crm-client",
  "audience": "https://login.example.com"
}
```

Responses leave `private_key` out of `auth`.